# Retention reference: Claude for M365 local data

The Claude for M365 add-ins keep their data in the browser storage of the webview that Office provides, and different kinds of data follow different retention rules.

| Data | How long it lasts |
| - | - |
| Conversations in `claude-chat-history` and `claude-chat-history-second` | Each store holds the 50 most recent per user, per organization, per Office app. Older ones are deleted automatically. |
| Memory notes in `claude-memory` | Until the note is deleted or the browser profile is wiped. |
| Sensitivity label list in local storage | Until sign-out. A list that is 7 days old is removed at the add-in's next read of it. |
| Data with no rule of its own | Until the user deletes it or the browser profile is wiped. |

**Storage quota can shorten conversation retention.** When the browser profile fills up, the oldest conversations are deleted to free space. Office on macOS and Safari work differently: no conversation is deleted for space, but one that no longer fits stops being saved, and messages after its last save are lost.

**Memory notes outlive chats.** A memory note is something Claude saves in `claude-memory`, and clearing saved conversations leaves notes in place. No setting lets users view or delete them. Claude can delete a note itself, for example when asked to forget something. The user also has a direct control at the moment of saving: the chat shows a notice with an Undo button, which either removes the note or restores the text it had before.